Freshness carries a weight of 0.4 when Anthropic's enterprise-search plugin ranks results for a Status question, against 0.3 for Decision, 0.2 for Document and 0.1 for Factual. Keyword match peaks at 0.4 for Document, with 0.3 for Decision and Factual and 0.2 for Status. Authority is highest for Factual at 0.4, then Document 0.3, Decision 0.2 and Status 0.1. Completeness weighs 0.3 for Status, 0.2 for Decision and Factual, and 0.1 for Document. These four weighted factors form the relevance scoring in the plugin's search-strategy skill.